**Q: What's the "misconception test" in the k12-teacher-skills math guidance?**

It is how Anthropic's `k12-lesson-plan-creation` skill picks the exit ticket for a math lesson. The rule is that a student who holds the lesson's primary anticipated misconception must get the exit ticket wrong. If that student would get it right, the item is an affirming instance, and the skill tells Claude to swap it for the discriminating one. Two patterns illustrate the swap. A lesson that distinguishes X from not-X exits on the not-X case. A lesson that fixes a placement habit exits on a problem where that habit produces a wrong answer.